**The schema has `comments_status: "available"`, so attestation comments must be retrievable somehow. What setting gets me that value from the Compliance API's Security posture endpoint?**

There isn't one to look for: this endpoint returns no comments. The schema does define `available`, meaning that comments were read and that a `null` `comment` is either absent or was saved moments ago. What `GET /v1/compliance/organizations/{organization_id}/security_posture` actually sends is `not_enabled` or `not_permitted`, and every `comment` in every `attestation` is `null`.

Be careful what you conclude from that. An attestation can carry a comment that is visible on the Security posture page while the response shows `null`, so `not_enabled` plus a `null` `comment` is not evidence that the attestation has no comment.